A member may be puzzled to find themselves signed out of their individual Claude plan, or of a second organization, after an action taken by their Claude Enterprise administrator. That is expected behavior. Sign-in sessions belong to the person's Claude account, not to a single organization, so ending them is felt everywhere that account is used. The request with this reach is the Admin API's beta sign-out, `POST /v1/organizations/users/{user_id}/sign_out`.